**Why runners can exit during an Agent Proxy update**

Runners can exit around a proxy update in two ways. One that comes up while the proxy is restarting may be unable to register, and then exits. One that loses the proxy for more time than its lease covers can also exit, interrupting its sessions. A restart is still required, because a self-hosted Agent Proxy keeps its old version until then, even with the new Claude Code installed. On a VM, it is done with this command:

```bash
sudo systemctl restart agent-proxy
```